**Q: I've now told Claude Code five separate times that we use pnpm, not npm. Is there some way to make it know our project basics from the start?**

There's a one-time fix. Open the repo, run `claude`, and type:

```
/init
```

Claude Code then reads your project structure and writes a file called `CLAUDE.md` that holds your build commands, architecture, and conventions. Every future session in that repo starts from `CLAUDE.md` automatically, so you stop re-explaining things like "we use pnpm, not npm."

Run `/init` once per repo; it takes about thirty seconds. Keep the resulting file under two screens long, since it serves as a cheat sheet and not as documentation.